**Getting the content of a plugin version**

The content of an organization plugin's version is served at the `/content` path: GET /v1/organizations/plugins/{plugin_id}/versions/{version}/content. Unlike retrieving the version, which yields a `PluginVersion`, this request yields a `BinaryAPIResponse`. In the Anthropic Python SDK the method is named `download` even though the URL ends in `content`. Its signature is `client.organization.plugins.versions.download(version, *, plugin_id, **params)`, with a positional `version` and a keyword-only `plugin_id`.

```python
versions_api = client.organization.plugins.versions
response = versions_api.download(version, plugin_id=plugin_id, **params)
```